A backend developer at a travel startup is modelling API responses as typed records. He has reached the call that looks up a certificate on a tunnel, and he needs to know what kind of thing comes back so he can name and describe the record properly.

Get Tunnel Certificate, part of the Claude Tunnels API, returns a `BetaTunnelCertificate` object. That object represents a CA certificate attached to a tunnel. One call to `GET /v1/tunnels/{tunnel_id}/certificates/{certificate_id}` yields one such object, so his record describes a single certificate, and its `type` field reads `"tunnel_certificate"`.

He names his record after `BetaTunnelCertificate` and keeps it in an isolated module, because the Tunnels API is in research preview and may change without a deprecation period. His client sends the required `anthropic-beta: mcp-tunnels-2026-06-22` header with the request.